**Reading or changing one federation issuer**

When the task concerns one particular federation issuer on the Claude platform, its ID goes into the path `/v1/organizations/federation_issuers/{federation_issuer_id}`, and the HTTP method decides what happens. Retrieving the issuer takes **GET**, which the beta organization API calls Get Federation Issuer. Changing it takes **POST** on that same path, under the name Update Federation Issuer. The credential in both cases is an `org:admin`-scoped OAuth access token rather than an Admin API key, which these endpoints do not accept.